# Questions and answers: models, agents and credentials in Claude Code settings

All the keys here have the scope `Any file`, meaning the user file (`~/.claude/settings.json`), the project file (`.claude/settings.json`), the local file (`.claude/settings.local.json`) or managed settings deployed by an organization.

**How do I limit the models people can choose?**
Set `availableModels`. It restricts which models users can pick.

**Can extended thinking be switched off across the board?**
Yes. `alwaysThinkingEnabled` is the key that turns extended thinking off for every session.

**I have a named subagent. Can a session begin as that subagent?**
The `agent` key does this. Sessions start as the subagent you name and take on its prompt, its tools and its model.

**Which model replies when Claude consults the advisor tool?**
The one you pick with `advisorModel`. Be aware that the advisor is deprecated and turns off starting in January 2027, so a workflow built on this key has a limited life.

**Do `agent` and `advisorModel` overlap?**
They choose models for different purposes. Through `agent`, the session gets the named subagent's model along with its prompt and tools. `advisorModel` concerns the model that answers Claude's requests to the advisor tool.

**Our API credential comes from a command we run. Can Claude Code use it?**
`apiKeyHelper` exists for this case: it generates the API credential with your own command.